**I'm new to the Python Claude Agent SDK and just built a Redis adapter to hold session transcripts. Is there a ready-made test I can run with pytest?**

Yes. The Python SDK includes a conformance suite for `SessionStore` adapters, the objects that mirror transcripts to your own backend. Install pytest first:

```bash
pip install pytest
```

Then call the suite from an async test marked `@pytest.mark.anyio`, where `MyRedisStore` is your adapter class:

```python
import pytest
from claude_agent_sdk.testing import run_session_store_conformance


@pytest.mark.anyio
async def test_my_store_conformance():
    await run_session_store_conformance(MyRedisStore)
```

The argument is a zero-argument factory, meaning something callable with no arguments that produces a store. `run_session_store_conformance` calls it once per contract to build a fresh store. Handing over the class itself works when its constructor takes no arguments; otherwise pass a lambda that constructs the store.